**Reading error messages from a Claude apps gateway**

Sam staffs the help desk at a company that runs Claude Code behind a Claude apps gateway, its own sign-in and spend-limit service. Developers ask him when their limit comes back and paste errors into tickets.

Claude Code 2.1.321 (November 9, 2026) improved three kinds of gateway message:

- Error messages began showing the gateway's address without any user name or password.
- The spend limit error began giving the reset in the user's local time, as in "resets 4pm (America/Los_Angeles)".
- Sign-in limit messages, in Claude Code and on the `/device` page, stopped naming gateway settings.

Sam can tell developers to read the reset time as their own clock time. For a sign-in limit, the pasted message will not reveal which setting is involved, so he asks the gateway admin to check the gateway's own log, which still names it.